The self-hosted Agent Proxy is where to block a host so that neither Claude's WebFetch tool nor shell commands in Claude Code sessions can reach it. Block the host at the proxy and keep runners under the runner egress rule. Relying solely on `deniedDomains` in Claude Code's sandbox settings falls short, because that list applies to sandboxed shell commands, and WebFetch can still reach a host that the proxy allows.